Carta Healthcare's early systems used natural language processing (NLP) to extract clinical registry data automatically, but pattern recognition could not replicate clinical judgment. Hannah Glaser, the company's Applied AI Applications Manager, said in Anthropic's April 8, 2026 article: "That's where Carta Healthcare started years ago with NLP, and it's exactly why we moved to LLMs." The company evaluated several models before settling on Claude. In Glaser's words, "No other model we evaluated showed the same capability for understanding and interpreting clinical documentation."